**Troubleshooting Agent Skills on Claude Platform with evaluation results**

Agent Skills are instruction directories, each built around a `SKILL.md` file, that Claude uses for specific workflows. When evaluation results for a deployed Skill look bad, the kind of failure points to the fix.

**Symptom: the Skill activates whenever a user mentions a spreadsheet, including in plain conversation about data.**
This is a triggering accuracy failure. The Skill should activate for the right queries and remain inactive for unrelated ones. When trigger accuracy declines, update the Skill's description or instructions.

**Symptom: an older Skill stopped activating after a new one was added.**
Suspect a coexistence conflict, in which one Skill degrades another. Commonly the newcomer's description is too broad and captures triggers that belonged to existing Skills. Narrow the descriptions or consolidate the overlapping Skills.

**Symptom: the Skill points to files that aren't in its directory.**
The Skill fails on isolation behavior, the measure of whether it works correctly by itself. Running it alone is the test for this dimension.

**Symptom: reports keep arriving with formatting errors or missing data.**
Output quality is the failing dimension. If it stays consistently low, rewrite the instructions or add validation steps.

**Symptom: validation steps get skipped, or the wrong library is used.**
Record this under instruction following, which measures how accurately Claude follows what the Skill says.

**Symptom: several updates have shipped and the failures remain.**
Persistent failure across updates is the signal to deprecate the Skill.